"AI Fluency: Framework & Foundations" is a learning path about the foundations of working effectively with AI. It covers prompting, evaluating output, and knowing when AI is the right tool and when it isn't. The Claude Academy course "Introduction to Claude Cowork" recommends it as one way to go deeper, alongside "AI Capabilities and Limitations", "Claude 101", and the Claude use-case library.